**`computer_20251124` and `computer_20250124`: when to upgrade**

`computer_20251124` and `computer_20250124` are the earlier, beta versions of Claude's computer use tool. An integration on either one keeps working without changes on the models listed for its version; for example, Claude Opus 4.7 uses `computer_20251124` and Claude Haiku 4.5 uses `computer_20250124`. Upgrade before moving to a model, such as Claude Opus 5.6, that accepts the `computer_toolset_20260801` toolset but not your version. Make all of the migration changes together.